**Q: I'm a product manager and I mostly live in Claude Code. Someone told me Anthropic's Product Management plugin only runs in Cowork. Am I out of luck?**

No, the plugin works in Claude Code too. The Product Management plugin, published in Anthropic's knowledge-work-plugins GitHub repository, is primarily designed for Cowork, which is Anthropic's agentic desktop application. Cowork is the main target, but it is not the only place the plugin runs.

Its scope is the full product management workflow, which it divides into six areas: writing feature specs, managing roadmaps, communicating with stakeholders, synthesizing user research, analyzing competitors, and tracking product metrics.